**I've worked with Certificate Transparency and the Go checksum database. How much of that carries over to Anthropic's log?**

The core idea carries over directly: Certificate Transparency, the Go module checksum database and the Access Transparency transparency log (beta) are all built on the same transparency log technique. For serving the data, Anthropic's log follows [C2SP tlog-tiles](https://c2sp.org/tlog-tiles), an open specification that exposes a log as signed checkpoints plus static, cacheable tiles of hashes and entries. Because of that layout, a client can fetch the hashes and compute every proof itself. Tooling built for tlog-tiles can parse the log's checkpoints, tiles and proofs. You read it through the Compliance API, and endpoints and response shapes can change during the beta.